**I assumed the Dash plugin for Claude only runs searches and can't open the actual documentation pages. Is that right?**

No, searching is only one of the things it does. The Dash plugin in the Claude marketplace connects Claude to Dash, the macOS API documentation browser, and its listing names four abilities. It can list the installed docsets, which are the sets of documentation in your Dash library. It can search across both documentation and code snippets. It can load full documentation pages, so Claude is able to open a whole page as well as search for it. Finally, it can enable full-text search for specific docsets.